**Can a mod on the MCP Discord really ban people? And who keeps the mods in check?**

Temporarily, yes. A Community Moderator in the Model Context Protocol (MCP) project may warn, mute or temporarily ban users for Code of Conduct violations. The role comes with moderation rights and tools on Discord and GitHub Discussions, along with access to private moderator channels, and moderators are listed in `MAINTAINERS.md`.

Oversight rests with the Core Maintainers, who lead the project technically. They may remove a moderator for either of two reasons: failing to uphold moderation standards or violating the Code of Conduct. A moderator who wants to leave the role may step down at any time.